**Q: I dropped our status line script into a user's home folder and Claude Desktop ignores it. Does the location matter?**

It does. Claude Desktop on third-party (3P) runs the status line program, the one that prints your organization's text above the message box, only from a location that users can't change.

- **macOS and Linux:** root must own the file and every parent folder, group and others must have no write access, and the path can't be under `/home`, `/net`, or `/Volumes`.
- **Windows:** the file must sit under `Program Files` or `Program Files (x86)` on the drive where Windows is installed.

On macOS and Linux, check the whole chain of folders, because one parent folder that isn't owned by root or is group-writable breaks the rule even when the file itself is correct.